**Does telling Claude a call ended also kill the job?**

It doesn't. Halting a build or other background work is up to the application's code, and nothing sent to the Claude API does it. What Claude receives is a `failed` result for the async tool call. That result opens with whatever identifies the work (a job ID, for example), continues with leftover output Claude hasn't seen, and finishes with `This tool call was stopped before it finished. Its outcome is unknown.`